Blank speech bubbles keep turning up in a knitting-pattern designer's chat window. The front end draws a bubble for every event whose name begins with `agent.`, on the theory that each one has something to say.

In Claude Managed Agents (beta), the reply itself comes in `agent.message`. Two other agent events report on the process instead.

`agent.thinking` signals that the agent is making forward progress through extended thinking. It is a progress signal only and does not carry the thinking content, so a "working on it" indicator suits it better than a bubble.

`agent.thread_context_compacted` reports that conversation history was compacted to fit the context window. A thin divider in the transcript, or a log line, can mark that point in a long design session.

Neither event contains the answer that the knitter asked for.